The owner of a small furniture company has a written description of the promotional video he wants and no idea which video or audio generator to open first. Runway Agent is built to make that choice for him. It is one of two core Runway products, the other being Runway Ads, that use Claude as their reasoning layer. Both rest on a system that draws on the expertise of Runway's creative experts to choose the right model and prompt for every shot. In Runway Agent, Claude's reasoning combines with that expertise to direct 60+ media models from one conversation. Anthropic's case study on Runway says this takes customers from a brief, the description of what they want made, to a finished creative asset in hours instead of days.